A 400 on creating a Claude Managed Agents (beta) session, while older sessions keep working, can come from a tool name. Three places are worth inspecting: the session's own agent once overrides are taken into account, each agent on its roster, and each agent listed in `workflows.predefined_agents`. If any of them has a custom tool whose name begins with `ant__`, the new session is refused. Only new sessions are affected by this refusal.